Migration from Claude Fable 5.1 to Claude Fable 5.2 or Claude Mythos 5.2 came with two named steps in the November 9, 2026 release notes. The first belonged before the switch: check whether the code changes `system`, `tools`, or earlier messages, since a request that failed the prefix check with `prefix_mismatch_behavior` unset got a 400 error on every account. The second was to move from `computer_20251124` to the computer use toolset. That earlier tool returned a 400 error on the new models everywhere except Amazon Bedrock.